"Identify failure modes early" is a technique in Anthropic's article "Fix software bugs faster with Claude" (October 28, 2025). The developer asks Claude to name the scenarios that trigger specific errors, such as timeouts, rate limiting or missing fields, before diving into code. The example prompt is "What could cause pagination to silently drop results in this API call?" In response, the article says, Claude outlines common culprits like cursor mishandling, connection limits and race conditions. The article names Claude Sonnet 4.5 as the model providing analysis in Claude.ai.